**Triage runbook for Claude Tag**

A triage runbook is a team's own document of settled answers, kept in whatever form the team already uses, such as a Google Doc. It helps when people keep posting the same questions in a Slack channel, because Claude Tag can use the agreed answers instead of deriving one from channel history each time. The runbook can state which requests have a standard answer, which route to an owner, and which the team answers itself.